**One base class or two?**

How many base exception classes a developer meets when handling Claude API errors depends on the Anthropic SDK's language. With Java, C# and TypeScript there is one listed base: `AnthropicServiceException`, `AnthropicApiException` and `APIError` respectively. With Python, Ruby and PHP there are two, one of which has `Status` in its name. Python and Ruby call them `APIError` and `APIStatusError`, while PHP calls them `APIException` and `APIStatusException`. TypeScript shares the name `APIError` with Python but has no `APIStatusError`.